Scriptwriters at a podcast network revise episode outlines many times a day inside Claude projects. A production dashboard cached each outline's file ID on Monday, and by Wednesday its requests to Claude's Compliance API return 404 for exactly the outlines that people edited most. The dashboard labels them "deleted".

The label is probably wrong. For a file in the new projects experience, a request that uses an ID from before the file's last save usually gets a 404 while the file remains. This is an exception to the general rule, under which a 404 naming a resource means that it does not exist or was already deleted.

For these files, the dashboard should treat a cached ID as possibly outdated once the file has been saved again, and it should not report a deletion on the strength of the 404 alone.